**Policy override warning in Claude Desktop**

The policy override warning was added in Claude Desktop v5.1231.0 (2026-11-10) for third-party (3P) deployments. It is raised when other Claude Code managed settings on a computer override the app's policy on that computer. The warning surfaces in three places: the diagnostic report shows it along with the fix, local Code sessions show a notice, and the organization's OTLP collector gets an event.